`configs` on the `agent_toolset_20260401` entry is how a code-review agent in Claude Managed Agents (beta `managed-agents-2026-04-01`) switches off `web_fetch` and `web_search`. That built-in toolset shares one `tools` array with a custom tool, `run_linter`. Either web tool should be enabled only when the job as described needs the web. The `auto` policy on both entries means that a call can pause for approval.

```json
"tools": [
  {
    "type": "agent_toolset_20260401",
    "default_config": { "permission_policy": { "type": "auto" } },
    "configs": [
      { "name": "web_fetch", "enabled": false },
      { "name": "web_search", "enabled": false }
    ]
  },
  {
    "type": "custom",
    "name": "run_linter",
    "description": "Run the project linter on a file",
    "input_schema": {
      "type": "object",
      "properties": {
        "file_path": { "type": "string", "description": "Path to lint" }
      },
      "required": ["file_path"]
    },
    "permission_policy": { "type": "auto" }
  }
]
```